**Who made a browser tool call, and how it is identified**

A browser tool call in the Claude Messages API can come from one of two parties. The model may invoke the tool directly, or a server tool may invoke it on the model's behalf. Tool use blocks for `file_upload`, `find`, `form_input` and `get_page_text` report which of these happened in a field of type `ToolUseCaller`, named `caller`. Each of those blocks also has an identifier string limited to letters, digits, underscores and hyphens, with at least one character. That field is `id`, and its exact pattern is:

```
^[a-zA-Z0-9_-]+$
```